A 400 response to a Claude API request that adds a workspace to a telemetry destination can come from the destination's type. Destinations with `workspaces.type` set to `all` keep no list of workspaces, so an add request against them gets that status. Updating the destination's `workspaces` is what changes its coverage in this case. Add a Telemetry Destination Workspace, the beta endpoint for adding one entry, works on destinations that have an `include` or `exclude` list.